No request from a customer can delete or amend an entry in Anthropic's Access Transparency transparency log (beta), because the Compliance API offers nothing but reads for it. The whole surface consists of six `GET` endpoints:

```text
https://api.anthropic.com/v1/compliance/transparency_log/checkpoint
https://api.anthropic.com/v1/compliance/transparency_log/keys
https://api.anthropic.com/v1/compliance/transparency_log/inclusion
https://api.anthropic.com/v1/compliance/transparency_log/consistency
https://api.anthropic.com/v1/compliance/transparency_log/tile/{level}/{index}
https://api.anthropic.com/v1/compliance/transparency_log/tile/entries/{index}
```

Together they serve the append-only record of Access Transparency events that Anthropic keeps for an organization once Access Transparency, which is available to eligible customers, is enabled.